**Troubleshooting: new Access Transparency events look uncovered by the transparency log**

*Applies to:* the Access Transparency transparency log (beta), read through the Compliance API.

*Symptom:* The Activity Feed serves new events, but the checkpoint your verifier works from has a tree size that does not reach them. A checkpoint is the signed statement of the log's size and root hash.

*Possible cause:* Something is replaying an old checkpoint. A stale copy conceals how large the log now is, so recent events seem to fall outside it. Checkpoints must never be cached.

*Check 1: fetch directly.* Call `GET /v1/compliance/transparency_log/checkpoint` without your usual HTTP layer and compare the tree size with the one your verifier saw:

```bash
curl --fail-with-body -sS \
  "https://api.anthropic.com/v1/compliance/transparency_log/checkpoint" \
  -H "x-api-key: $ANTHROPIC_COMPLIANCE_ACCESS_KEY" \
  -H "anthropic-version: 2026-10-21"
```

*Check 2: look for a shared cache.* None belongs in front of these endpoints. Only the client that made the request may cache a response, which is why `private` appears in every `Cache-Control` header and responses include `Vary: x-api-key`.

*Check 3: review the client's own cache rules.* Two kinds of response are safe to keep: full tiles (blocks of Merkle hashes) and full entry bundles (blocks of leaf bytes). Their content is fixed, and they arrive with `Cache-Control: private, max-age=604800, immutable`. Checkpoints, proofs, keys, partial tiles and errors all arrive with `Cache-Control: private, no-store`. A client rule that caches everything under `/v1/compliance/transparency_log/` ignores that split.

*If the checkpoint is fresh:* An inclusion proof becomes available once a checkpoint covering the event's position is published, normally very shortly after the event appears. An earlier request returns `404`; retry after a short delay.